A finance analyst, Ruth, wants a script to pull her division's Claude spending figures every month instead of copying them from a screen. She needs a credential for the script and isn't sure whom to ask.

In Claude for Government, the credential is an Admin API key that reads **Usage and cost reports**. Release 2026.11.12.1 changed who can create such a key. Any Owner or Primary Owner of the organization can create it, and so can a tenant administrator who is acting as an Owner in that organization.

Ruth can therefore go to any Owner of her division's organization and doesn't have to wait for the Primary Owner. The organization admin portal's page for these keys is named **Admin API keys**.